**A waiting Claude Code session shown as working, not done**

Sessions still waiting on MCP tasks, monitors or background commands used to be reported as done. That status changed to working on November 16, 2026, when Claude Code 2.1.326 was released, and the pending items started being listed as well. Both improvements were made to the reports Claude Code produces under OSC 7501, the Program Status Protocol.